**How many tools to give a Claude agent**

When choosing tools for an agent built on Claude, keep the count low, keep each tool simple, and define clearly what each one is for. Agents perform best under those conditions. Two working examples of the design are Computer Use and Claude Code, each of which operates with what the Claude Academy course "Claude with Amazon Bedrock" calls a focused toolset.